Agent sessions that sometimes lasted for days brought Datadog both a gain and a new burden. The gain was agents that were significantly more useful. The burden was that every agent came up with its own tools, glue code and conventions, and people had to stand between agent execution and tooling built for human users. A July 2026 claude.com article linked these longer sessions to approaches like Claude Managed Agents.